**I assumed the egress range cloudflared uses also tells me what address types my MCP server can have behind a Claude Platform MCP tunnel. Same thing, right?**

No, those are two different hops. The cloudflared-to-edge egress range concerns the outbound connection from cloudflared to the tunnel edge. Your MCP server sits on another hop, the one from the proxy to the upstream.

On the proxy-to-upstream connection, MCP tunnels (research preview) support IPv4 only, so your upstream MCP server has to be reachable at an IPv4 address. That hop also has its own address check: as SSRF protection, the proxy by default dials only the RFC1918 private ranges `10.0.0.0/8`, `172.16.0.0/12`, and `192.168.0.0/16`.